**Troubleshooting: `AnthropicInvalidDataException` appears long after the request succeeded (Anthropic Java SDK)**

*Symptom.* A call to `client.messages().create(params)` returns normally. Later, in code that reads a field of the `Message`, the Java SDK throws `AnthropicInvalidDataException`.

*Cause.* With default settings, the SDK accepts a Claude API response whose contents don't match the expected types and raises nothing at that point. The exception is thrown only when your code directly accesses the mismatched property, which may be far from the request.

*Fix 1: fail at the call site.* Chain `validate()` onto the response to confirm upfront that all of it is well-typed:

```java
import com.anthropic.models.messages.Message;

Message message = client.messages().create(params).validate();
```

*Fix 2: look at what arrived.* The underscore-prefixed method for a property returns a `JsonField`, which wraps the raw JSON value. Using `id` as the example property:

```java
import com.anthropic.core.JsonField;
import java.util.Optional;

JsonField<String> id = client.messages().create(params)._id();

if (id.isMissing()) {
    // no such key in the JSON response
} else if (id.isNull()) {
    // key present, value is literal null
} else {
    Optional<String> text = id.asString();
    Optional<MyClass> custom = id.asUnknown().map(value -> value.convert(MyClass.class));
}
```

The two first branches separate an absent property from one explicitly set to null. `asString()` yields an `Optional<String>` that tells you whether the value came as a string, and `asNumber()` and `asBoolean()` make the same check for numbers and booleans. When the value isn't the documented type, `asUnknown()` combined with `convert(...)` attempts to deserialize it into a class that you define, shown here as `MyClass`.